The first group-to-role mapping in a Claude for Government organization should be a directory group that holds all of the organization's Owners, mapped to **Owner**. A role controls access to the admin portal, and an Owner who is left out of that group can lose that access. Primary Owner is not available as a mapping target on the Group mappings page. That role is granted on the Users page instead.